Field inspectors are spread across five organizations in Nadia's Claude for Government tenant. She wants them all on one value for a setting, whatever their organizations chose, while office staff keep what they have.

She locks a tenant-wide group setting. On the tenant Config page she chooses the inspectors' directory group in the scope bar, expands the setting, picks **Must use this value**, and saves. The lock reaches the people that group's settings apply to. They get the locked value even if their organization has set a different one, and organizations cannot set their own value for that group while the lock is in place. Other people in those organizations are not affected.

An inspector who also belongs to a higher-priority group with any configuration gets that group's settings instead, without the lock.